Hosting an authorization request at your own URL and expecting Claude's authorization server to download it won't work in signing in with Claude (beta), since `auth.claude.com` doesn't fetch requests that way. A pushed authorization request is a different mechanism and remains available: the app takes the returned `request_uri` and adds it to the authorization URL. The discovery document records the restriction on app-hosted URLs by setting `request_uri_parameter_supported` to `false`.